**Q: Logging question: when I store Claude's reply after a prefill, will the saved text include the words I supplied?**

It won't unless you add them. A Messages API response to a prefilled request (one whose last message is `assistant` text that you wrote) contains only the continuation. On Claude Opus 4.5, the prefill `The answer is (` produced a `text` value of `C` and nothing more. Building the complete string is your application's job, as in this Python snippet, where `message` is the response:

```python
prefill = "The answer is ("
text = next(block.text for block in message.content if block.type == "text")
full_text = prefill + text  # The answer is (C
```

This applies to Claude 4.5 and earlier models that aren't retired on your platform, since other models reject prefills with a 400 error.